The effort parameter steers adaptive thinking, the mode in which a Claude model decides how much to think. Its default on the Claude API depends on the model. Claude Opus 4.6 and Claude Fable 5.2 default to `high`. Claude Opus 5.6, Claude Sonnet 5.6 and Claude Haiku 5.5 default to `medium`, so the legacy and current Opus models start from different values.